**In the claude-for-manufacturing sample NCR, the suspect quantity looks like the entire lot and not just the parts that failed. Am I reading that right?**

You are. The sample nonconformance report (NCR) in the NCR contract of the claude-for-manufacturing plugin, in anthropics/claude-plugins-official, records 3 parts found but 480 suspect. All of its figures are made-up sample data.

```yaml
qty_found: 3
qty_suspect: 480
scope_basis: lot
```

The `scope_reasoning` field justifies the wider scope: "All 480 parts on WO-88201 were machined from LOT-77219 on one setup with no intervening tool change, so the whole lot is suspect until sampled. The 3 found were a first-article recheck, not a full inspection." One lot, one setup and an unchanged tool mean the cause could have reached every part, and only a few parts had been looked at.